A slide deck and a quiz are not handed to an AI assistant in the same way, because each kind of teaching material calls for its own strategy. The educator works out which materials are needed and for what reason, using awareness of the problem and understanding of the platform. Claude Academy's AI Fluency for Educators course calls this part of material creation Delegation, the first name in its 4D list of Delegation, Description, Discernment and Diligence.